**Q: What's in Part 1 of the legal-clinic ramp walkthrough?**

Part 1 of the ramp walkthrough, the student onboarding in Anthropic's legal-clinic plugin (anthropics/claude-for-legal), introduces the student's own clinic through five topics:

- **Practice areas:** what the clinic handles, what it doesn't, and where to refer someone with an out-of-scope issue.
- **Clients:** who they are, what they are facing, and their languages.
- **Jurisdiction:** which courts, which judges, and the local quirks.
- **Case management:** how cases are tracked, where files live, and what a well-documented case looks like.
- **Supervision:** how review works in this clinic.

On supervision, Claude is told to be specific about what happens before anything goes to a client or a court, such as entering a review queue or checking with a named professor.